# Mock interview: fallbacks and refusals on a threaded support bot

*Setting: a candidate is asked about a support bot on the Claude API. It uses message threads, the Messages API beta (header `message-threads-2026-08-12`) that stores a conversation briefly so that continue requests send only new messages. It also uses the `fallbacks` field for server-side fallback models.*

**Interviewer:** A colleague wants to add `fallbacks` only on turns that look risky. Thoughts?

**Candidate:** That fails inside a thread. A request that adds the field, or drops it, gets a 400 `thread_fingerprint_mismatch`. We send it on all requests or none, though we can alter its value along the way.

**Interviewer:** A fallback model answered, and we'd like the rest of the chat to stay with it.

**Candidate:** A thread keeps one model, so we begin another. I look in `usage.iterations` for the `fallback_message` entry, take the model given there, and use it as `model` in a new create request. That request has no `fallbacks` field.

**Interviewer:** Our logs show a Claude Sonnet 5.6 thread returning `stop_reason: "refusal"` with `fallbacks` set and no error. Is that a bug in our code?

**Candidate:** Not necessarily. On Claude Sonnet 5.6 and Claude Opus 5.6 threads, the API might skip the fallback models silently and return the refusal. If we want them attempted, we send the full conversation without `thread`. Where a tool runner uses a thread, we switch the thread off.

**Interviewer:** And if we accept the refusal and move on?

**Candidate:** We don't continue that thread. The next one leaves out or rephrases the turn that caused it. The SDK's thread helper starts the new thread for us.